**Q: My manager wants a chart of Claude Code commits per model from our OpenTelemetry data. I assumed one session equals one model, so this should be exact, right?**

That assumption doesn't hold: one Claude Code session can span multiple models, so the chart can only be an approximation. Build it by joining your commit data (`claude_code.commit.count`) against `claude_code.token.usage` or `claude_code.cost.usage`, which carry the `model` attribute, using `session.id` as the key.

Before you join, restrict the token or cost side to rows where `query_source` is `"main"`. Without that filter, auxiliary requests and subagent requests in the same session can credit its commits to a model that didn't make them. Label the result as an estimate when you present it.